**Q: I'm writing a C++ desktop app on Windows that joins Zoom meetings, and I need to handle breakout rooms. Does any Claude plugin cover that?**

Yes. The partner-built Zoom plugin in Anthropic's `knowledge-work-plugins` GitHub repository includes a breakout rooms example guide. It belongs to the plugin's `meeting-sdk` skill, in the Windows part, at `partner-built/zoom-plugin/skills/meeting-sdk/windows/examples/breakout-rooms.md`.

The guide shows how to manage breakout rooms in the Zoom Windows Meeting SDK, and its examples are in C++. It opens by explaining the five roles that control breakout rooms and then walks through setting up a listener that receives those roles. The Zoom plugin as a whole is a Claude plugin for planning, building and debugging Zoom integrations.